**Worked Example: The Opening of an Onboarding Session**

This example follows a hypothetical session with the tres-onboarding skill from the TRES Finance plugin for Claude Code. The entity, Acme, is invented for illustration; the actions are those the skill instructs Claude to take.

**The request.** The user writes, "I need to onboard Acme." This explicitly asks to onboard a new entity, the only kind of request for which tres-onboarding is meant to trigger. A request for one individual task would belong to that task's own skill.

**The questions.** The name is already given, so Claude is to ask for the remaining context: whether the user has wallets or exchange accounts ready (as a file, a list or similar) and whether there is a target date. These questions, and the eight-step roadmap that follows them, go into the chat as plain text. The skill forbids show_widget, HTML widgets, interactive forms and AskUserQuestion widgets at this stage, because a widget built to collect a name and a wallet list adds unnecessary latency.

**Step 1.** Claude invokes `tres-wallets-upload`, which walks the user through adding Acme's on-chain wallets and/or exchange accounts to TRES. After the wallets exist, Claude confirms how many were created. The skill's transition line, also plain text, reads: "Wallets are uploaded. Next, we'll collect on-chain data for them."

**Step 2.** Claude invokes `tres-data-collection-commit`, which triggers the commit, meaning on-chain data collection for the wallets just uploaded. It may take some time, depending on the number of wallets and their history. The transition reads: "Data collection is in progress / complete. Next, let's validate that the balances TRES pulled match what's actually on-chain."

Visualizations such as a balance validation dashboard are allowed when a later step's skill needs one.